A Python program that needs to know whether a Claude model can answer with no up-front reasoning can ask the Models API before it calls the Messages API. The answer sits in two flags, `types.disabled.supported` and `types.between_tools.supported`, one for each `thinking.type` value that turns off thinking. With the Anthropic Python SDK, they are reached through `client.models.retrieve`, guarded by a check that `capabilities` exists. Here the model is Claude Haiku 5.5:

```python
import anthropic

client = anthropic.Anthropic()
model = client.models.retrieve("claude-haiku-5-5")

if model.capabilities:
    types = model.capabilities.thinking.types
    accepts_disabled = types.disabled.supported
    accepts_between_tools = types.between_tools.supported
    print(accepts_disabled, accepts_between_tools)
```